**Q: I look after a set of customer accounts and I don't write queries. If I add Gainsight (CS) from the Claude marketplace, what could I ask Claude about, and can I just use ordinary English?**

The Gainsight (CS) listing says the queries are made in natural language, so an ordinary question is the intended way in. It names three kinds of data that Claude can query from Gainsight CS: customer health scores, renewal timelines and product usage. A question about how healthy an account is, when a customer is due to renew, or how much a customer uses the product falls within what the listing describes.